`gcp_service_account_key` credentials in a Claude Tag Bundle keep their secret in `key`, a field of the `auth` object that accepts up to 65,536 bytes. The `private_key` of an `oauth2_jwt_bearer` credential has the same limit, and no other credential field has a larger byte limit. Sending a bigger `key` to the Claude Tag API returns `400` with no error code. The API is in beta and is available to Claude Enterprise organizations only.